**After running a command for Claude's bash tool, I only send back stdout. Is that enough, and what happens once I reply?**

Send stderr too. With the Claude API bash tool, the `tool_result` block you return should hold the command's output with stdout and stderr together. Each tool call is a single round trip: Claude returns a `tool_use` block containing the `command`, your application runs it in its bash session, and you return the combined output. From there Claude does one of two things. It either asks for another command in the same session, which begins a new round trip, or it responds with text. Your loop should handle both outcomes.